The stubbing fallback, in the claude-api skill's build-eval workflow, is a thin test-mode wrapper placed around a Claude app's entry point. It mocks only the dependencies that touch production, namely database writes, outbound emails and external side effects. All other code stays real. The eval runner, the script that executes each test input, calls this wrapper in place of the entry point. It is the right pick when, among the invocation options, it is the closest to production that is safe to run N times in a row.